The team behind a chess-coaching site has settled on `claude-opus-5-6` for the assistant that maintains its opening-database scripts. The Java developer now has the agent builder open and needs to know how to express that choice.

For Claude Managed Agents (beta), the Java SDK wraps the model ID in `BetaManagedAgentsModel`, a class from the package `com.anthropic.models.beta.agents`. Its `of(...)` method takes the ID string, and the result goes into `.model(...)`:

```java
import com.anthropic.models.beta.agents.AgentCreateParams;
import com.anthropic.models.beta.agents.BetaManagedAgentsModel;

var agent = client.beta().agents().create(AgentCreateParams.builder()
    .name("Opening Database Assistant")
    .model(BetaManagedAgentsModel.of("claude-opus-5-6"))
    .system("You maintain scripts for a chess opening database.")
    .build());
```

The model is set on the agent object. A session can override it, for that session only, through the `agent_with_overrides` form of `agent`.